**Q: Hiring, firing and worker classification all turn on location. Which Claude for Legal agents review those decisions with that in mind?**

Three review agents in the `employment-legal` plugin of Anthropic's Claude for Legal take jurisdiction into account. Termination Reviewer runs a proposed termination against jurisdiction-specific risk flags. Hire Reviewer reviews offer letters and restrictive covenants with a jurisdiction check. Worker Classification Screener tests a proposed engagement against the controlling state test. Their commands, in the same order, are:

```
/employment-legal:termination-review
/employment-legal:hiring-review
/employment-legal:worker-classification
```

Anthropic says a risk flag from these plugins is an aid to the reviewing attorney's own analysis, not a statement of Anthropic's view of the law.